**An agent with many tools and few in use**

Some AI agents give Claude 10 or more tools even though most of them go unused in a typical request. The definitions of those tools, which explain to Claude what each one does, still take up tokens every time. Such an agent benefits from holding the definitions back and adding one to what Claude reads only after Claude has looked that tool up. The feature that does this is tool search, and many tools with few used per request is the case it is meant for.